Update Service Account Workspace Member, the beta Claude API endpoint that changes a service account's role in a workspace, does not operate on archived workspaces. If the `workspace_id` in `POST /v1/organizations/workspaces/{workspace_id}/service_accounts/{service_account_id}` points to a workspace that has been archived, the call returns HTTP 400 instead of the 200 response that a successful role change produces.